**How big can an image for Claude be on Bedrock?**

*I send high-resolution photos to Claude through Amazon Bedrock. Is there a cap per picture, and does Google Cloud differ?*

Each image is capped at 5 MB on Amazon Bedrock and on Amazon Bedrock (bedrock-runtime). That figure applies to the base64-encoded form, so measure the encoded string and not the file on disk. Both Bedrock options also have a lower total request size, which matters when one request carries several photos that individually fit.

As for Google Cloud, Claude Models on Google Cloud (Google managed) has a request size limit below the Claude API's. Base64 is the only image source on all three of these platforms, so a URL or Files API reference can't be used to shrink the payload.